After a client project wrapped up, freelance designer Noor had six draft mockup pages left over from Claude Code sessions on her laptop. She wants the rejected drafts gone, but the client may still open one of them.

Each draft is a Claude Code artifact, a web page published to claude.ai (Pro, Max, Ultra, Team, and Enterprise plans). To remove one, Noor runs `/artifacts`, selects it, presses `d`, and confirms. The key applies to artifacts she owns, and it works outside a cloud session, so her local terminal is the right place for it.

Deletion is permanent. Once she confirms, the artifact's link stops working for everyone, Noor included. The draft her client still visits would become unreachable to both of them, so she should leave that one in place until the client is done with it.